**Upgraded `anthropic` to 1.x and now this throws `TypeError` before I send any request. Why?**

```python
import httpx
from anthropic import Anthropic

client = Anthropic(http_client=httpx.Client())
```

The client comes from the wrong package. The `anthropic` Python SDK 1.x uses `httpx2`, the maintained fork of `httpx`, and a client from the old `httpx` package passed as `http_client=` raises `TypeError` at construction. That is why the failure appears on the line that builds `Anthropic`. Create the HTTP client from `httpx2`:

```python
import httpx2 as httpx
from anthropic import Anthropic

client = Anthropic(http_client=httpx.Client())
```

An `httpx.AsyncClient` needs the same change. The SDK's own `anthropic.DefaultHttpxClient` is another option, as it is already based on `httpx2`.